A personal finance writer is preparing a column about one widely held fund. He needs a compact overview of how it is rated, how it has performed, what it owns and what it costs, and he wants the cautions alongside the favorable points.

For that job, the Morningstar plugin for Claude includes a skill named `fund-summarizer`. It is used when summarizing a fund or ETF, and the summary draws on six elements: Morningstar ratings, returns, risk, holdings, fees and caveats. The writer's questions about rating, performance, ownership and cost are covered by ratings, returns, holdings and fees, while risk and caveats supply the cautions.

Once the plugin is added to Claude, he asks for a summary of the fund. The plugin works with Morningstar's proprietary data and research through the Morningstar MCP server.